A developer named Tomasz builds a desktop assistant that connects to MCP servers, and he keeps a private spreadsheet of extra labels he would like every tool to carry. Before pushing for them, he wants to know who decides whether new fixed labels are worth having.

The discussion belongs to the Model Context Protocol's Tool Annotations Interest Group. Its charter asks, as an open question, whether additional static tool annotations are worth standardizing beyond today's set (`readOnlyHint`, `destructiveHint`, `idempotentHint`, `openWorldHint`), and which of them would serve both server authors and client authors. A label useful only to Tomasz's client therefore addresses half of that question; his strongest examples show value on both sides. The group collects use cases and reviews SEPs that propose new or modified annotations. Its output is recommendations, and binding specification changes are made through the SEP process.